A tutor watches an automated solver patch the same combinatorics proof again and again, and wonders at what point it will admit defeat. The tool is math-olympiad, a Claude Code plugin in the anthropics/claude-plugins-official repository, which practices calibrated abstention: it says "no confident solution" rather than bluff.

The point at which it gives up is the abstain threshold, set per model tier in `model_tier_defaults.md` and counted in consecutive revise cycles (rounds of revising the proof) that fail. On Haiku and on Sonnet, the threshold is 3 consecutive failed revise cycles. On Opus it is 5, and the file's stated reason for the longer allowance is to "trust the model's ability to eventually fix" the proof. The tutor can expect an abstention after the third failure in a row on Haiku or Sonnet, and after the fifth on Opus.